**Q: My wrapper around the Claude API call has always pulled out the text and returned just that, since text is all I display. Any reason to change it now that I'm adding tools?**

Yes. For tool use, have the wrapper hand back the entire message object. A response can be made of several content blocks, and a tool request is one of them, so returning only the text drops everything that isn't text. With the Anthropic Python SDK, end your chat helper like this, where `params` is the dictionary of request arguments:

```python
message = client.messages.create(**params)
return message
```

Every block is now preserved for the code that calls the helper. When you want something to show the user, extract the text from the message in a separate step.